**Following one upload: who ends up deciding?**

In a Claude Enterprise organization with Inference hooks and file checks (beta), an upload meets several forks, and the organization's AI security server decides only on some paths.

**Fork 1: is a frame sent?** Anthropic can settle the matter without contacting the server. It can refuse the file, as with one over the size limit, or let it proceed, as with one that no file check covers. There is a third case: Anthropic has to send content but can't read the file. No frame goes out, and the **Failure handling** setting decides.

**Fork 2: what did the label read produce?** A frame always includes `sensitivity_labels`, whose `type` determines its other fields. `found` comes with `labels`. `unreadable` and `not_checked` come with `reason`, which is `null` when no named reason fits. `not_applicable` comes with neither.

Anthropic waits 1 second for labels, and a read that runs out of time is reported as `not_checked` with `time_limit`. The same type carries `not_supported` when the upload route doesn't read labels, and `failed` when the read failed, Anthropic skipped it, or its answer couldn't be relied on. In these cases a frame did arrive, so the server needs a verdict ready.

**Fork 3: does the server answer properly?** HTTP 200 with `{"action": "allow"}` or `{"action": "deny"}` decides the upload. A rejected frame is a webhook failure, and an HTTP `413` is no exception. Failure handling then applies, and under **Allow the request** the file proceeds uninspected. Outside shadow mode such failures count toward the circuit breaker, whose trip also stops prompt checks.